`setup.sh`, the provisioning script in Anthropic's Deal Desk workshop, is idempotent: running it again reuses the existing IDs instead of creating duplicates. The coordinator agent is the one exception. It is recreated fresh at v1 on every run, because `agents.update` in the Claude Managed Agents API cannot remove an existing `multiagent` block from an agent.